**Q: When I hand my accountant the close packet from a Xero month end, how will she know what data it was built from?**

The packet says so. The month-end-prep skill in Anthropic's Small Business plugin tells Claude to state the scope, and for a Xero ledger the packet's "Reconciled" line reads: "Xero (ledger: bills, invoices, and bank transactions for the month)." The wording matters because Xero has no single read for a monthly transaction register. An accountant reading the packet needs to know that the register was assembled from documents plus bank lines and was not exported as one report.